Orchestration lowered both the score and the bill for Claude Fable 5.2 on Anthropic's internal defect-search benchmark, in pre-release runs on Claude Managed Agents. As an orchestrator at `high` effort over Claude Sonnet 5.5 subagents, it reached mean F1 0.833 for $165 USD per run. Claude Fable 5.2 alone beat that at every effort level, including `low`, where it scored 0.866 for $357 USD. The widest gap was to solo `high`: the orchestrated setup trailed by 7.5 points (95% interval 6.1 to 9.0) and cost 71% less.